**Questions and answers: incidents and documents in claude-tag-plugins**

These answers concern the plugins for Claude Tag (@Claude) in the GitHub repository anthropics/claude-tag-plugins.

**Which plugin is built for on-call duty?**
That is claude-tag-oncall, which brings oncall support to @Claude in Slack. Its five areas are alert triage, incident investigation, sitreps, postmortems and rotation handoff.

**Which plugin tells who is on call?**
The pagerduty plugin covers who's on-call, together with incidents, schedules, escalation policies and services.

**How do datadog and grafana differ?**
Dashboards appear in both. Beyond them, datadog spans logs, metrics, monitors, SLOs, events, traces and incidents, while grafana spans datasource queries, alerting, annotations and folders.

**What does sentry add?**
It gives access to issues, events, projects, releases and stats.

**Which plugin can create or update Confluence content?**
The confluence plugin reads, creates and updates content. It also searches pages and handles spaces and comments.

**What about Google Drive and Notion?**
With google-drive, the agent can search, read, upload and share files, work with folders, and export Docs and Sheets. The notion plugin handles search, pages, databases, blocks and block children.

**Is there a way to search more than one system?**
The enterprise-search plugin searches across all connected sources. It can also read documents and submit relevance feedback.